**Q: My company makes Bash sandboxing mandatory in Claude Code. I keep adding sandbox fixes to my repo's `.claude` settings files and nothing changes. Am I doing something wrong?**

You are probably saving them in the wrong place. When an organization requires Bash sandboxing, Claude Code can ignore changes saved in a project's `.claude` settings files. Put your sandbox fixes, such as a new host in `sandbox.network.allowedDomains`, in `~/.claude/settings.json` instead.

One limit remains after you move them. Managed settings, which an admin edits, can lock a setting, and you cannot change a locked setting yourself. If the fix you need touches a setting that managed settings lock, ask an admin to make the change there.